**I assume the Zoom plugin's maintainers want humans checking technical details because AI can invent APIs. Is that right? And why are "gotchas" singled out too?**

Your assumption matches the stated reason. The contributing guide for the partner-built Zoom plugin in anthropics/knowledge-work-plugins says technical accuracy requires human review because "AI may hallucinate APIs or features," meaning that an assistant's draft could describe an API or feature that does not exist. Gotchas, which the guide describes elsewhere as common mistakes and limitations, are listed for a different reason. According to the guide, knowledge of real-world gotchas "Comes from actual development experience," so a human reviewer is required for that part of an AI-assisted skill contribution as well.